**Briefing: Tools and Permissions of the Adobe Experience Manager Plugin**

*What it is.* The Claude marketplace lists a plugin for Adobe Experience Manager (AEM). It can be added to Claude, and its stated purpose is managing Adobe Experience Manager content.

*How requests are made.* The plugin's marketplace listing says that users write in plain language. Among the tasks it names for this style of request are updating a page or a campaign, scheduling content, and finding assets for the experience that the user is authoring.

*Tools provided.* The listing names five tools:

- `list-aem-environments`
- `lookup-api-spec`
- `read-api`
- `write-api`
- `delete-api`

Three of the names end in `-api` and begin with read, write and delete. The remaining two, `list-aem-environments` and `lookup-api-spec`, refer by name to AEM environments and to an API specification.

*Limits on changes.* On the question of what the plugin may alter, the listing makes one claim, which is that every change made through the plugin respects the user's AEM permissions. The word used is "all," so the claim as written extends to any change that the user requests, including a plain-language update to a page or campaign. A team reviewing the plugin can read the tool list, which includes `write-api` and `delete-api`, together with this statement about permissions.